Removing old screenshots is the right way to shrink a desktop agent's history on some Claude models and the wrong way on others. The dividing line is preserved thinking. Where a model lacks it, the application prunes, meaning that it deletes older screenshots. Where a model has it, deletion invalidates later thinking, so pruning is to be avoided. For that second group, a Claude API computer use loop should use on-demand compaction, which is in beta.